**`get_weather` as an agent's only tool (Python)**

`get_weather` in the call below is a custom tool, and it is the sole tool of this Claude Managed Agents (beta) agent. The `tools` list holds no `agent_toolset_20260401` entry, so the agent gets no built-in tools. The schema has one required string, `location`.

```python
agent = client.beta.agents.create(
    name="Weather Agent",
    model="claude-opus-5-6",
    tools=[
        {
            "type": "custom",
            "name": "get_weather",
            "description": "Get current weather for a location",
            "input_schema": {
                "type": "object",
                "properties": {
                    "location": {"type": "string", "description": "City name"},
                },
                "required": ["location"],
            },
        },
    ],
)
```